**Q: After installing Anthropic's Small Business plugin, a tool I'd already connected shows up in two places. I'm guessing it's one tool listed twice and I can leave it alone?**

A: Your guess is correct. A tool that you connected before installing the plugin may appear once under your own connectors and once on the plugin's Connectors tab. Both entries refer to the same tool. Either one works, because the Small Business plugin uses whichever entry is authorized. You never need to connect both, so an already authorized entry is enough.